At an investment research shop, analysts using Claude for Excel through an LLM gateway see a button labeled "Always allow FactSet tools" when Claude asks to use that connector. The administrator, Ben, combs through the settings for a way to hide it.

There is none. In the Claude for M365 add-ins, no slug in `disabled_features` (the key that turns off individual features) and no other configuration key removes the "Always allow" button from a connector's approval card. The `permission_mode.accept_all_edits` slug also leaves connector "Always allow" choices unaffected.

What Ben can control is whether users have the connector at all. To keep it from them, he leaves its server out of the `mcp_servers` configuration key. If he manages the add-in from the Enterprise Admin Console, he withholds the server there instead.